The kickoff model for Zoom Realtime Media Streams (RTMS) is webhook-driven: the backend waits for an RTMS start webhook event and only then starts stream processing. The `zoom-rtms` skill in the partner-built Zoom plugin (anthropics/knowledge-work-plugins) describes this model, and its quick start with the `@zoom/rtms` SDK follows it by joining only after a start event arrives.

```javascript
import rtms from "@zoom/rtms";

const RTMS_EVENTS = ["meeting.rtms_started", "webinar.rtms_started", "session.rtms_started"];

rtms.onWebhookEvent(({ event, payload }) => {
  if (!RTMS_EVENTS.includes(event)) return;
  const client = new rtms.Client();
  client.join(payload);
});
```